**Several MCP clients and transports in one Java application**

A Java application can run several Model Context Protocol (MCP) clients and is not tied to one way of connecting them, since both Streamable HTTP and `STDIO` are available as transport types. Those clients are initialized automatically, their lifecycle is managed for the application, and they plug into the tool execution framework of Spring AI. This set of features belongs to the Spring AI MCP client.